Auction lots at a small antiques house get their catalogue blurbs from the Claude API whenever a cataloguer finishes photographing an item, which can mean a quick run of requests or a long wait. Would keeping the cached prompt alive longer pay off? The developer has request timestamps and no usage data.

The TTL walk answers this. It sorts the timestamps and counts a prompt-cache hit whenever the gap to the previous request is <= the TTL (the entry's lifetime), since reads refresh the entry. Run the walk once for each cache TTL the platform offers, over the same timestamps. The difference between the durations is the ceiling of the longer-TTL lever on this traffic. If the shorter duration yields 140 hits out of 200 requests and the longer one yields 170, the longer TTL can gain at most those 30 requests.